Logs from a ferry-timetable app's coding agent keep only one token total per finished job, and the developer wants to line up her spend with Anthropic's SWE-bench Pro cost figures. She first needs to know how those figures were built. Anthropic priced its subset runs the way a customer's organization is metered with prompt caching: on every request, the prior prompt is counted as a cache read, and the new tokens are counted as a 5-minute cache write. The counts came from the runs' own usage records and were checked against a customer ledger.

To match that method, she should record usage for each request, split it the same way, and apply her model's own cache-read price, which differs by model. Working from job totals resembles what Anthropic did for Claude Fable 5.2, where the metering was applied to each attempt's token totals, so those costs are estimates.